**Do trusted guests get a new ID every time someone adds them? I figured I couldn't follow one outside person across records.**

You can follow them. In the compliance activity feed (`GET /v1/compliance/activities`), a guest's `trusted_guest_id` is the same on every record of that guest within the organization. It is a tagged ID such as "mttg_01HX...".

Two activities cover a member's list of trusted guests for meetings. `meeting_trusted_guest_added` records that a member put an external guest on their list, and `meeting_trusted_guest_removed` records that a member took one off. Both include `trusted_guest_id`, so grouping by that field shows a single guest's additions and removals in your organization.

```
GET /v1/compliance/activities?activity_types[]=meeting_trusted_guest_added&activity_types[]=meeting_trusted_guest_removed
```